Sessions for a restaurant group's menu-costing agent are started by a Claude Managed Agents deployment, not by the developer's own code. She knows how to cap spending on a session she creates herself, and wonders how to cap the ones the deployment launches.

The cap can be set on the deployment. Since August 7, 2026, deployments have accepted the same budget that sessions take, and a deployment applies it to each session that it starts. The budget is a hard limit on spend, priced at public list rates, with the amount written in cents. For a $3 limit per session she sets "300".

Any session that hits the limit pauses with the `budget_reached` stop reason and resumes when its budget is changed or removed.